**Reference entry: `perf_fields`**

**Applies to:** evals of Claude-powered apps built with `/claude-api build-eval`.

**What it is.** During the grading step, the app's owner is offered a menu of side-channel metrics, which are values that the eval runner can log for each case besides output quality. The metrics that the owner picks become `perf_fields`.

**Location.** The eval's `_state.json` file.

**Examples of what can be picked.** Whether the model refused on a case, and whether its response hit `max_tokens`. Both are recorded separately from the quality grade.

**Effect.** A picked metric is shown as a column in two views:

- the report, in its full viewer;
- hillclimb's status table, used when hill-climbing on the eval afterwards.

A metric that was left unpicked has no column in either view.

**What it does not control.** The field is a display choice. Regardless of its contents, the runner records `model` and `usage`. That is why cost can be skipped at first without loss: `cost_usd` can be added if the owner has a change of mind.

**Example.** A team evaluating a recipe-rewriting feature picks only the refusal and `max_tokens` metrics, since incomplete recipes are its main worry. Those two columns appear in the full viewer and in the status table, and no cost column does. A month later the team is weighing a migration to a new model and wants to compare spend. Because `model` and `usage` were recorded all along, it adds `cost_usd` at that point.